When an ad's audience is changed, the audience data resets, so undoing the edit does not immediately restore the earlier state, and the effect of the edit is hard to see up front. A budget increase, by comparison, is shown in an example as reversible "Yes, immediately". On these grounds the Change Playbook of the ad-manager skill, in Anthropic's small-business plugin, ranks targeting changes as riskier than budget changes.